**Q: I assumed MCP interceptors would need their own protocol and have to run as a separate proxy. Is that the design?**

No on both counts. The MCP Interceptors Working Group charter of 2026-04-21 plans for interceptors to be discovered and invoked through the JSON-RPC patterns that the Model Context Protocol (MCP) already uses. Interceptors are a proposed primitive for validating or transforming an agent's context operations. They also aren't tied to one topology: the charter names in-process, sidecar, and remote service among the deployment models, and demonstrated interoperability across those three is one of the group's success criteria. Running separately from the server is therefore one option among several. All of this described intended work when the charter was written, since the proposal, SEP-1763, was still in Draft.